**Q: One long-lived Claude Managed Agents session needs a different tool list from all the others built on the same agent. Do I have to clone the agent and start over?**

There's no need to. Wait until the session is `idle`, then call `sessions.update()` with a new `agent.tools`, a new `agent.mcp_servers`, or both. The change is a session-local override: it applies to that session and leaves the agent object as it was.

Two details are worth knowing. The values you send replace the existing ones, so include every tool or MCP (Model Context Protocol) server that the session should keep. Also, `vault_ids` is create-only, so this call can't attach another vault (credential store) to go with a newly added server.